The pitch-deck skill in anthropics/financial-services has a rule for the colored instruction boxes that a task creator leaves in a PowerPoint template: they "show WHAT to create, not HOW to format." In Phase 3, template population, Claude is told to delete these placeholder boxes and create properly formatted content in their place. The skill also sets an order for the work. Each section is populated with its mapped content first, and formatting that matches the template style is applied afterward.